**Q: Our runtime is losing support soon. Is it legitimate to use lighter human review to finish the modernization in time?**

Yes, provided the added risk is accepted openly. Anthropic's guide "How to prepare for AI-driven code modernization projects" (September 23, 2026) says the promotion policy, the tiered path that sets how deeply humans review each change, should reflect where a project sits between speed and review depth. A modernization racing to a hard deadline, such as a runtime losing support, needs a faster policy with lighter human review and an explicit agreement to accept more risk per change. One on a longer timeline can afford deeper review and a slower cutover. Stakeholders will differ by risk appetite and constraints, so the guide suggests locking the choice in before work starts.